**Who does what when Claude needs outside help**

When a question calls for a function that the developer has offered, the work is split between Claude and the developer's server. The server opens by sending the question with schemas describing the available tools. Claude's part is to decide that one is needed and to reply with a request naming it and giving the required inputs. Execution belongs to the server, which runs the function and then passes the result back to Claude. These five steps (send, decide, request, execute, return) make up the standard tool use flow.